**`has_more` on the batch list just means "there's a next page", right?**

Not quite, because it depends on which way you are paging. In the response of the Claude API's List Message Batches endpoint (`GET /v1/messages/batches`, documented in the beta API reference), `has_more` is a boolean that indicates whether there are more results in the requested page direction. The direction comes from the pagination cursor you sent. A request with `after_id` asks for the page after a given object, so `has_more` speaks about further results that way. A request with `before_id` asks for the page before an object, so `has_more` refers to results in that direction instead. A paging loop can keep requesting while the value is `true` and stop once it is `false`.